**Q: We already use thinking with Claude, and a teammate wants to tune the effort parameter too. Can we treat the two as unrelated, and is our choice of effort final for a conversation?**

No on both counts. The Claude API's effort parameter interacts with thinking, so consider the two settings together. Effort comes in levels, and moving between them involves a tradeoff between cost and quality, which should guide your teammate's tuning. The choice is not final either: there are two ways to change effort in the middle of a conversation. The levels, the cost-quality tradeoffs, the interaction with thinking and both mid-conversation methods are described at `https://platform.claude.com/docs/en/build-with-claude/effort.md`.